# Case Study: Enabling a Calendar Tool During a Paused Turn

A trip-planning assistant on Claude Fable 5.2 offers several hundred integrations through the Claude API, and a typical traveler uses two or three. Its requests include the tool search tool. The model has preserved thinking, which ties each `thinking` block to the `system` prompt, `tools` and messages that preceded it.

**Starting layout.** Integrations the traveler hasn't enabled are absent from `tools`. A large, mostly unused catalogue calls for this arrangement, as do tools that connect late, such as a plugin, an MCP server or a permission granted mid-session. Tool search adds a firmer reason: it can find and call deferred tools, so a calendar tool listed in advance with `defer_loading: true` could be called before the traveler allowed it.

**The event.** The traveler grants calendar access while the latest assistant turn is paused on a server-tool result.

**First attempt.** The app appends the calendar tool as deferred and immediately adds a `role: "system"` message with a `tool_addition` block, using the beta `mid-conversation-tool-changes-2026-07-01`. The API answers with a 400. In that position it accepts a text-only system message but no tool change, whether `tool_addition` or `tool_removal`.

**Corrected order.**

1. Resume the paused assistant turn.
2. Wait until the transcript ends in a user message, either the traveler's next message or a `tool_result` turn.
3. Append the calendar tool to `tools` with `defer_loading: true`.
4. Append the system message containing `tool_addition`.

Earlier reasoning survives because a deferred tool that nothing has referenced yet is outside the prefix being compared. Adding the calendar as a regular tool would not have that protection, and a regular tool is never appended.